The Productboard connector for Claude, listed in the Claude marketplace, is summarized in one line: "Analyze customer feedback, develop your product roadmap, and automate product ops with Claude." That line names three uses. The first concerns what customers say, the second concerns the product roadmap, and the third concerns product ops, which the listing illustrates with recurring work such as creating status updates and flagging stale features.